**Our engineers tell me the dataset is anonymized. I assume that means the privacy-legal triage skill just waves it through?**

It doesn't. In Anthropic's claude-for-legal repository, the privacy-legal plugin's use-case-triage skill says that calling data "anonymized" does not automatically produce PROCEED, the classification that lets an activity go ahead without a Privacy Impact Assessment. The skill instructs Claude to ask two things: how the data was anonymized, and whether re-identification is realistically possible given that particular data set. Expect follow-up questions about the method your engineers used. The skill also notes that data which is only pseudonymized remains personal data under GDPR, so the label your team applies does not settle the result.